A small veterinary clinic keeps its appointment software in Go, and one engineer has been building JSON bodies by hand with `net/http` to ask Claude for reminder texts. Every new request field means more string keys and more chances for a typo.

Anthropic publishes a library for this job: the Anthropic Go SDK, which gives Go applications convenient access to the Claude API. It requires Go 1.25 or later, so the engineer checks the toolchain version first and then installs it:

```bash
go get github.com/anthropics/anthropic-sdk-go/v2
```

The import path ends in `/v2`, yet the package name used in code is `anthropic`:

```go
import (
	"github.com/anthropics/anthropic-sdk-go/v2" // imported as anthropic
)
```

From there, the hand-built bodies give way to Go types such as `anthropic.MessageNewParams`, sent through a client made with `anthropic.NewClient`.